A lab cluster or server that worked with the standalone Claude Science app needs a fresh connection, machine by machine, after you move to Claude Science (beta) in Claude. Eligible machines are Apple silicon Macs and anything running Linux, with Windows Subsystem for Linux (WSL) counting as Linux. You choose between SSH, as in the app, and the recommended method, called remote control. Not every Team or Enterprise organization has these methods yet, and remote control is unavailable to HIPAA organizations.